**Communicating subtle requirements that instructions alone struggle to express**

Some requirements are subtle enough that written instructions have trouble capturing them. A prompt author can get these across to Claude by demonstrating the wanted output directly, which also makes the prompt far more reliable. This is showing as opposed to telling, and it is the reason that providing examples (sample input/output pairs, known as one-shot or multi-shot prompting) is such a powerful technique.